Access, in Claude Academy's AI fluency ecosystem, is what people can use, from the AI models themselves to the features that are switched on in the organization. Of the three levers in the framework (mindsets, skills and access), it is the one an organization controls most directly. Mindsets and skills can't compensate when access is missing.